Volunteers at a food bank ask an assistant on `claude-sonnet-5-5` which pantry sites are low on staples. The developer added the `code_execution_20260120` code execution tool, yet stock lookups still arrive one at a time, each passing through the model.

The stock tool never opted in to programmatic tool calling, the Claude API feature that lets Claude's code call your tools. A definition without `allowed_callers` defaults to `["direct"]`, so Claude is guided toward traditional, direct calls. The fix is one field at the top level of the tool definition, beside `name`, `description` and `input_schema`:

```json
{
  "name": "get_site_stock",
  "description": "Returns a pantry site's stock levels as JSON.",
  "input_schema": {
    "type": "object",
    "properties": {"site": {"type": "string"}},
    "required": ["site"]
  },
  "allowed_callers": ["code_execution_20260120"]
}
```

Keep the code execution tool, at `code_execution_20260120` or later, in the same request. Tools left without the field remain direct-call tools.